# Reading the signals when Claude Code loads a different copy of a plugin

When enabled plugins share a manifest name in a Claude Code terminal session, only some conflicts announce themselves. This lookup matches each signal to its cause. A skills-directory plugin is one stored under `~/.claude/skills/` or a project's `.claude/skills/`.

**`--plugin-dir copy of "<name>" ignored: plugin is locked by managed settings`**
Managed settings list an id in `enabledPlugins` whose name part matches your copy's manifest name. An entry of `false` locks the name just as `true` does, and your copy is not loaded.

**`Not loaded — the name "<name>" is already taken by a session-only plugin (--plugin-dir / --plugin-url), which takes precedence`**
This row on the `/plugin` **Errors** tab belongs to a skills-directory plugin displaced by a session-only plugin. If an installed marketplace plugin displaced it, the same `Not loaded` row names that installed plugin.

**A row saying which path shadowed a plugin**
Two skills-directory plugins collided. The one under `~/.claude/skills/` loaded, and the project's `.claude/skills/` copy did not.

**No message, but the marketplace plugin acts differently**
Provided managed settings do not lock the id, an enabled `--plugin-dir`, `--plugin-url`, or `CLAUDE_CODE_PLUGIN_DIRS` plugin replaces an installed marketplace plugin silently. `claude plugin list` will not reveal it, because the marketplace row reflects your settings and still reads as enabled. Start with `--debug` and search the log under `~/.claude/debug/` for `Plugin "<name>" from --plugin-dir overrides installed version`, the only record of the swap.